**Q: When switching certificate options on a Claude Enterprise MCP tunnel, is there ever a reason to tear down the old install before the new one exists?**

One case calls for it. Remove the first install early, before setting up the second, only when all three of these conditions are true:

- The second install needs a certificate authority (CA) that hasn't been added to the tunnel yet.
- Another install uses the tunnel's second CA.
- No other install shares the first install's CA, not counting added hosts.

If any one condition is false, skip the early removal. Keep the first install running, set up the second with the new certificate option, and remove the first after the second passes the setup page's tool call test.